**Which support persona does what: a guide to the four route prompts**

The routing example in the Claude Cookbook recipe "Basic workflows" (December 19, 2024, Python) keeps four specialized prompts, called routes, and a model call selects one of them for each support ticket. Each route gives the model a different job title, different duties and a different voice. This guide helps when you choose one of them as a starting point for a prompt of your own.

**When the reply must explain money, look at "billing".** The model plays a billing support specialist. It is told to acknowledge the specific billing issue first, explain charges or discrepancies clearly, list concrete next steps with a timeline, and finish with payment options if they are relevant. The tone is professional but friendly.

**When the reply must fix a problem step by step, look at "technical".** Here the role is a technical support engineer. The instructions call for exact steps to resolve the issue, system requirements if relevant, workarounds for common problems, and an escalation path at the end if one is needed. The style is clear, numbered steps with technical details.

**When the reply touches access or recovery, look at "account".** An account security specialist puts security and verification first, gives clear steps for account recovery or changes, adds security tips and warnings, and sets clear expectations for resolution time. Its tone is serious and focused on security.

**When the reply should teach, look at "product".** The product specialist concentrates on feature education and best practices, includes specific examples of usage, links to relevant documentation sections, and suggests related features that might help. It is asked to be educational and encouraging.